Prompt notes, a section of the `PLAN.md` template in Anthropic's single-agent-loop-kit repository, records what the fold step will need from each prompt. Folding means turning a subagent into a skill and tools in the main agent. The template asks for four kinds of note: hard limits that belong in tools, persona to drop, instructions about other agents, and router rules that conflict. The section is a bulleted list, left blank to be filled in.